**What kills long-running sessions after a self-hosted Claude Managed Agents downgrade, and which knobs prevent it?**

Size does. A session that has outgrown the old release's limits ends permanently at its next turn, so carry your current limits into the old files. For memory, repeat whatever limit the server has now: `server.resources.limits.memory` on Kubernetes, or the server's service in the old `docker-compose.yml` on Docker Compose. For session size, copy `limits.max_event_read_bytes` and `limits.max_model_request_bytes` if you raised them. The exception is 0.16.x or earlier: skip those two session-size settings, because such a release doesn't start with either one.